**`\@`: turning off file substitution for one string**

`\@` at the start of a string tells the Anthropic CLI (`ant`) that the at-sign is literal text. It applies in the two places where `ant` would otherwise swap the string for the contents of the file it names: stdin bodies and structured flag values. Write the escaped value unquoted or in single quotes.

```sh
ant beta:agents create <<'YAML'
name: Research Agent
model: claude-opus-5-6
system: '\@mentions in a question mark the sources to cite first.'
YAML
```